Two engineers on a podcast show-notes generator built with the Claude API keep arguing over whether small score movements mean anything. One of them proposes ignoring any change under five points, a figure he picked by feel.

A measured noise floor replaces that guess. On the eval's target metric, the noise floor is the half-width of the paired-difference 95% confidence interval at the current n × R, where n is the number of cases and R is the number of reps (repeated runs of each case).

It is computed from the baseline run, at the rep count that run actually used. If their baseline ran each case twice, R is 2, even if they hope to run more reps later. The resulting number then goes beside the room left to improve and the smallest gain they would ship on.